**Q: Figma Make is the only place Figma put Claude, right?**

No. Anthropic's Figma case study describes two products into which Figma integrated Claude, both of which turn ideas into code-backed software. One is Figma Make, which creates prototypes or apps. The other works in Figma Sites and adds interactivity to existing website designs. There, a designer selects elements and types a natural language prompt such as "add a hover effect that tilts when my mouse is over it." Claude generates the code for that behavior while preserving the details of the original design.